**I'm new to this admin stuff. When we leave the Salesforce beta in Claude Desktop, what should the place users get the plugin from point to?**

That place is the plugin marketplace entry, and it needs the current values: source `github`, repo `salesforce/salesforce-skills`, and ref `claude-prod-ga`. If you use MDM or a bootstrap server, the entry in the `allowedPluginMarketplaces` key should read:

```json
{
  "source": "github",
  "repo": "salesforce/salesforce-skills",
  "ref": "claude-prod-ga"
}
```

In the Enterprise Admin Console, marketplaces are at claude.ai → **Organization settings** → **Plugins** under **Desktop 3P**; confirm that **Ref** is `claude-prod-ga`. Change any copy in a group's permission policy too, and update the Salesforce MCP server entry as part of the same migration. The beta's plugin stops working after these changes.